**Do I need a new response parser for Claude Haiku 5.5's tokenizer?**

*A teammate says the tokenizer changed between Claude Haiku 4.5 and 5.5. I maintain our streaming client for the Messages API. How much of it do I rewrite?*

The tokenizer change doesn't touch your parser. Requests, responses and streaming events keep the same shape on Claude Haiku 5.5. The difference is in how text is counted. Claude Haiku 5.5 uses the tokenizer shared by Claude 4.7 and later models, and identical input text comes out at approximately 30 percent more tokens than on Claude Haiku 4.5. Treat that figure as a rough guide, since the exact increase depends on the content. Spend your review time on whatever you measure or budget in tokens.